**I'm the admin for a group about to start using Binder Gauntlet. Does anyone at Anthropic look at what we run, and what happens if something seems outside what we declared?**

The Binder Gauntlet guide in Anthropic's anthropics/life-sciences repository says that automated systems screen usage under the program the skill runs in. People at Anthropic review flagged activity only, and in rare circumstances. Anthropic also monitors usage against the scope your organisation declared. If something looks out of scope, Anthropic notifies the admin, which in your case is you, and gives your organisation one week to respond. The guide lists three ways to do so: explain the usage, narrow the scope or dispute it.